A podcast production service keeps a listener open on each agent session. When an editor removes a session, the connection closes and the listener keeps trying to reconnect as though something had broken.

Claude Managed Agents (beta) has separate events for deletion and for errors. `session.deleted` means the session was deleted. It ends any active event stream, and the session emits no further events, so the listener should stop and clean up.

`session.error` means an error occurred during processing. It includes a typed `error` object (`Error` in C# and Go) with a `retry_status` field, named `retryStatus` in Java and PHP and `RetryStatus` in C# and Go. The service's error handling belongs on this event, where it can read the error object and its `retry_status`. Treating `session.deleted` as final ends the reconnect loop.